**Q: Claude Code on Bedrock in the EU. If I type the full ID `claude-opus-5-6`, it stays in my region, correct?**

Not necessarily. As of Claude Code 2.1.354, a full model ID such as `claude-opus-5-6` can go to the `global.` profile on Amazon Bedrock if your region has no profile for it. To stay in your region, map the ID to a regional profile in `modelOverrides`.

That release kept Bedrock on an older Opus and Sonnet in the EU, Japan and Australia while those regions have no 5.6 profile. If you do want global profiles, this setting moves all models to them:

```
ANTHROPIC_BEDROCK_REGION_PREFIX=global
```